The Post-hoc Analyzer agent in the skill-creator plugin starts work only after the blind comparator, the agent that judges two outputs labelled A and B, has determined a winner. It then unblinds that result by examining the two skills and the two execution transcripts behind the outputs. The stated goal is actionable insight on two questions: what made the winner better, and how the loser can be improved.